`CLAUDE_CODE_ENABLE_FINE_GRAINED_TOOL_STREAMING`, set to `0`, turns off a behavior that Claude Code 2.1.346 brought to Bedrock on AWS GovCloud:

```
CLAUDE_CODE_ENABLE_FINE_GRAINED_TOOL_STREAMING=0
```

That behavior is showing long file writes as they're made. The change applies where `ANTHROPIC_BEDROCK_BASE_URL` names the host for Bedrock on AWS GovCloud.